**`bedrock-mantle` endpoints and InvokeModel compared**

`bedrock-mantle` endpoints belong to Claude in Amazon Bedrock, and they take beta names, the identifiers of experimental Claude features, in the `anthropic-beta` header. The InvokeModel API on Amazon Bedrock works differently: it reads beta names from the request body and not from a header. They go in the body's `anthropic_beta` array, with each name as its own element:

```json
"anthropic_beta": ["feature1", "feature2"]
```

The header name has a hyphen, while the body field has an underscore.